Technical writer Noor is adding clickable shortcuts to her company's engineering handbook, each opening Claude Desktop on a particular server. She wants a short caution beside them and needs to know what readers should look at, and when.

The shortcuts are Claude Desktop SSH links: `claude://code/new` links with an `ssh_host` parameter, which open the page for starting a new Claude Code session on a remote machine. They require Claude Desktop v2.110.0 or later. Anyone can write such a link, so users have checks to make at two moments:

* **Before confirming**: Desktop asks for confirmation before it selects the connection, and users should check the host and the folder.
* **Before sending**: Desktop fills in the link's prompt without sending it, and users should check the prompt and the selected environment.

Noor puts those four items above the list of links.